**Which types a listener imports depends on its trigger**

A time-based (scheduled) listener in Anthropic's email-agent demo needs only two types:

```typescript
import type { ListenerConfig, ListenerContext } from "../types";
```

The standard listener import, which is also used for the labeled event, adds a third type, `Email`:

```typescript
import type { ListenerConfig, Email, ListenerContext } from "../types";
```

Both forms are prescribed by the listener-creator skill in the claude-agent-sdk-demos repository, which tells Claude to always import types from the correct location when writing these email automation files.